Organizations running Claude Code on Microsoft Foundry, Amazon Bedrock, Claude Platform on AWS or Google Cloud's Agent Platform can still deliver managed settings remotely, with clients pulling them from a self-hosted server in place of `api.anthropic.com`. One difference matters at launch: if that server is unreachable, the client stops with an error and doesn't use its cached copy. For the hourly refresh in the background, this channel and Anthropic's server-managed channel both fail open. The self-hosted component is the Claude apps gateway, and clients must be signed in to it.